**I've used generated worksheets before that said "see the table below" with no table anywhere. Does this skill guard against that?**

Its document integrity rules address exactly that. In the `k12-lesson-plan-creation` skill for Claude for Teachers, every in-document reference must point at something that exists in the lesson package. A direction like "jot it in the table below" means that table is on the page. An exit ticket that is collected separately prints as its own piece, and a reference table uses the same numbers as the problems it supports. Tasks aren't split up either: a task's prompt, what it works from, its supports and its answer space stay together on one page.